**Q: I'm building a model picker with the Anthropic TypeScript SDK and would love to stop hardcoding things like whether a model supports web search. Did the models endpoint get any richer?**

It did, mostly in version 0.132.0 (2026-10-07). That release added lifecycle stage fields and a lifecycle filter to `/v1/models`, and it added `line` to model objects. Model capabilities gained web search support, code execution support and `disabled` among the thinking types.

Version 0.135.0 (2026-10-15) then added `between_tools` to the thinking types in model capabilities. For your picker, 0.132.0 covers lifecycle, web search and code execution, while 0.135.0 or later is the version whose capabilities also include `between_tools`.